**Telling a failed manual control from a failed automatic one**

A report built on `GET /v1/compliance/organizations/{organization_id}/security_posture` in the Claude Compliance API may need to separate manual failures from automatic ones. The response offers no field that labels a control as automatic, manual or information-only, and both manual and automatic controls can report the `status` `failed`. The following combination, abridged from a control entry, indicates a manual control:

```json
{
  "status": "failed",
  "rating": "failed",
  "current_value": null
}
```

The deciding field for such an entry is `current_value`.